"Where is the button that generates the next signer?" A developer behind an orchestra's tour-logistics assistant has been searching for one. His team issued the deployment's server certificate from its own tooling, and the signer behind it is close to expiring.

In this setup, the new signer comes from the same place. When you supplied the server certificate for a Claude Enterprise MCP tunnel, you create the replacement certificate authority (CA) in your own certificate system. It has to be a self-signed root CA, and it has to meet all of the tunnel's CA certificate requirements, so check the full list before you create it.

Timing matters because the tunnel stack doesn't renew the CA, and requests fail when it expires. Finish the replacement before the expiry date. Once the root exists, save its certificate as `ca.crt` and add it to the tunnel with an Owner.